**What is in the agent's tools list in the Archive Session response?**

*I expected one entry per tool in the archived session, but the sample has a single object. What am I looking at?*

That object is a toolset. In the example response of Archive Session, part of the Managed Agents beta in the Claude API, `agent.tools` holds one entry of type `agent_toolset_20260401`:

```json
"tools": [
  {
    "configs": [],
    "default_config": {
      "enabled": true,
      "permission_policy": { "type": "always_ask" }
    },
    "type": "agent_toolset_20260401"
  }
]
```

It has a `configs` array, empty in this example, and a `default_config` object. The default config sets `enabled` to `true` and carries a `permission_policy` whose type is `always_ask`.